Text from a webpage can end up in both the tab URL and the input of a browser call, and a person approving that call will read them. For that reason anything beyond printable ASCII in those two values gets escaped first, then shown together with the member (action) name. This is the job of the `confirm` callable in the beta browser toolset of the Claude SDKs. Python uses `json.dumps(value, ensure_ascii=True, indent=2)`; TypeScript writes `\uXXXX` escapes:

```typescript
const shown = (value: unknown): string =>
  JSON.stringify(value, null, 2).replace(
    /[^\n\x20-\x7e]/g,
    (match) => `\\u${match.charCodeAt(0).toString(16).padStart(4, "0")}`
  );
```